BindCraft's default interface-physics filters, as reported in the methods of Pacesa et al. (2025), set four conditions on a binder design: shape complementarity > 0.60, more than 3 interface hydrogen bonds, fewer than 4 unsatisfied buried polar atoms at the interface, and binder surface hydrophobicity < 35 %. The binder-gauntlet thresholds reference in anthropics/life-sciences gives them for orientation and says to check inequality inclusivity against BindCraft's `default_filters.json` before quoting them as exact.